**Q: I'm new to Tres and picked "On-Chain Wallets" in the upload skill. Do I have to prepare a spreadsheet now?**

A spreadsheet is only one of two options. In Step OC-1, the first step of its on-chain flow, the tres-wallets-upload skill in the TRES Finance plugin for Claude Code tells Claude to ask how you want to provide your wallets, using `ask_user_input_v0`:

```
question: "How would you like to add your wallets?"
options:
  - "Upload a file (CSV or Excel)"
  - "Enter manually in a table"
type: single_select
```

Claude is instructed to wait for your answer and then continue with the matching option in Step OC-2, where the wallet data is collected: Option A for a file upload, Option B for manual entry.